Git-synced updates to member-owned plugins gained a waiting state on January 7, 2027: an update can be held for its content scan, and meanwhile the member keeps the version they already have. The rollout reaches organizations gradually. Two patterns in Plugins API code need updating as a result, namely assuming that the newest version is the served version, and checking the plugin's scan result to find failed updates.